**Q: Setting up my first custom role in Claude Enterprise. What actually happens when I pick "Always allow" versus "Blocked" for a connector?**

With "Always allow," every tool on the connector is available, and members can set their own approval to "Always allow" to skip the confirmation on each call. The role gives them that option, and each member chooses it in their personal approval menu. The organization-wide tool policy still acts as a ceiling, so the stricter of that policy and the role's grant applies.

With "Blocked," the connector or tool is hidden, and Claude can't see it or call it. If a member has several custom roles, the most permissive grant for each tool applies. Both levels affect only members whose role is set to "Custom."